**Q: Can you give concrete examples of what people ask Claude Cowork to do?**

Here are three requests of the kind that Claude Cowork handles:

- "Turn the research in this folder into a one-page brief."
- "Write a status summary from last week's Slack and Linear activity."
- "Update the forecast model with the figures from these PDFs."

Each one names a result and the material to draw on, whether that is a folder of research, activity in Slack and Linear, or a set of PDFs. Set the working folder before you ask, and use the Claude desktop app when the files involved are on your computer.